**Q: I write skills for Claude Code. Is there some way for a skill's text to know what effort level the session is running at?**

A: There is, starting with Claude Code 2.1.120. Put this placeholder in the skill's content:

```
${CLAUDE_EFFORT}
```

It references the current effort level, so the skill's text can refer to whichever level is active at the time and doesn't need one written in by hand. The reference goes directly in the content of the skill. Skill support for `${CLAUDE_EFFORT}` arrived in 2.1.120, so a skill that relies on it needs that release or a later one.